**`prefix_mismatch_behavior` in brief**

`thinking.block_binding.prefix_mismatch_behavior` is a Claude API request setting that fixes the outcome for thinking blocks that fail the prefix check, the test that all content before a block is unchanged. It requires the beta header `thinking-binding-controls-2026-08-01` and takes one of these values:

| Value | Result |
| --- | --- |
| `"error"` | The API rejects the request with a 400 error. |
| `"drop_block"` | The API drops the invalid blocks. |

In general, a failed prefix check might or might not produce a 400 error, and this setting lets the developer choose.